# Review: a team runbook for Claude Code's `/web-setup`

This draft covers `/web-setup`, the Claude Code CLI command that gives cloud sessions GitHub access through the GitHub CLI (`gh`) token. On Team and Enterprise plans it needs Quick setup turned on by an Owner.

```text
1. gh auth login
2. Authenticate Claude Code with an API key
3. /web-setup
4. Default environment runs our setup script
5. To invalidate the token: disconnect at claude.ai/customize/connectors
```

**Line 1.** Correct, and it can be skipped when `gh` is already authenticated.

**Line 2.** Change this. API key authentication doesn't count. Use `/login` with a claude.ai account, and verify through the **Login method** row of `/status`.

**Line 3.** Add "confirm the prompt". Also mention that afterwards `--cloud` starts cloud sessions from the terminal and `/schedule` creates recurring tasks.

**Line 4.** Wrong. For someone with no cloud environment, `/web-setup` tries to create **Default** after sending the token, and that environment has **Limited** network access and no setup script. Point readers to the environment selector to look for it, edit it, or add environment variables.

**Line 5.** Split this in two. Disconnecting at claude.ai/customize/connectors deletes the GitHub credentials that cloud sessions use, whether they came from the browser or `/web-setup`, and access stops until you reconnect. The token stays valid on GitHub and local `gh` remains signed in. Invalidating it means revoking it on GitHub: after a browser sign-in to `gh`, revoke the **GitHub CLI** entry under **Settings > Applications > Authorized OAuth Apps**. Warn readers that this signs the GitHub CLI out on their machines, and that cloud sessions regain access only after `gh auth login` and `/web-setup` are run again.